Two siblings each run an MCP server. Lena's serves public bus timetables, and she wants any app to connect. Marco's serves his workshop's parts inventory, and he wants only three apps he knows. Marco assumes they need different registration systems.

Client ID Metadata Documents, where a client's `client_id` is an HTTPS URL pointing to its JSON metadata, cover both. Under the Model Context Protocol proposal SEP-991, created 2025-07-07, servers maintain full control through flexible policies. An open server like Lena's can accept any HTTPS `client_id`, which gives maximum interoperability. A protected server like Marco's can restrict access to trusted domains or to specific clients. SEP-991 describes a server developer wanting to limit usage to a set of trusted clients as a common scenario.

Because SEP-991 is kept as a historical record, both should consult the current MCP specification for authoritative requirements.